**One `AssistantMessage` per content block, one shared ID**

`AssistantMessage` in the Claude Agent SDK corresponds to a single content block, not necessarily to a whole response. Claude Code emits one each time a non-empty block completes, so a response made of a text block and a tool call produces two of them. Each object holds only its own block, and the two have the same message ID. The path to that ID depends on the language.

TypeScript:

```typescript
message.message.id
```

Python:

```python
message.message_id
```